**Early 2026 model additions for TypeScript, by date**

Fast mode on `claude-opus-4-6` did not ship with the model's first appearance in Anthropic's TypeScript SDK. It was enabled on 2026-02-07 in release 0.74.0, two days after release 0.73.0 had delivered adaptive thinking and Claude Opus 4.6 on 2026-02-05. On 2026-02-17, release 0.75.0 introduced `claude-sonnet-4-6`. A preview model followed on 2026-04-07, when release 0.84.0 of `anthropic-sdk-typescript` began supporting `claude-mythos-preview`.